Doctolib's rollout of Claude Code made writing code faster and, according to Anthropic's case study, moved the bottleneck. The hard part became reviewing each change, checking it for privacy and security risk, and confirming that it behaves once it ships. Nicolas Klarman, Staff Engineer at the healthcare company, stated the aim: "Our goal is to implement comprehensive checks that humans cannot consistently perform due to time constraints."